A long-lived in-process watcher sits at the center of this app's orchestration, which is why serverless hosting is deliberately not a target. For a deployment that stays up, the container is built with `docker build -t research-desk .` and then started with the command below, which publishes port 3100 and mounts the `desk-data` volume.

```bash
docker run --env-file .env -p 3100:3100 -v desk-data:/srv/research-desk/data research-desk
```

The app being packaged is The Research Desk, the Claude Managed Agents workshop sample in anthropics/cwc-workshops.